A corporate paralegal receives a spreadsheet from the company's registered agent covering every entity and does not want to retype it line by line. The entity-compliance skill in the corporate-legal plugin (anthropics/claude-for-legal) can update its tracker from such a document:

```
/corporate-legal:entity-compliance --update --from-report
```

She uploads the compliance report, which can come from CT Corp, National Registered Agents or a similar service, as a PDF, CSV or Excel file. Claude reads it and extracts four things for each entity: the filing type and due date, the last filed date if the report has one, the good standing status with the date it was confirmed, and any flags or warnings from the agent. It then updates the matching entities. The skill treats a registered agent's compliance calendar as authoritative for her specific entities; the tracker organizes that data and does not replace it.